**Q: Our admin restricts MCP servers in Claude Code's managed settings, but I added mine in the Claude Desktop app, so those rules don't apply to it, do they?**

They do in Code sessions on that computer. Claude Desktop v5.1231.0 (2026-11-10) changed MCP servers added in the desktop app, desktop extensions included, to follow three things in an administrator's Claude Code managed settings: the MCP allow list, the MCP deny list and the plugins-only setting. Adding a server through the app, or installing it as a desktop extension, doesn't exempt it in those sessions. If a server you expected is missing, check the session's MCP list, which says which servers are kept out.